**`GET /v1/organizations/plugin_marketplaces`**

`GET /v1/organizations/plugin_marketplaces` is the Plugins API endpoint that lists plugin marketplaces. The result covers both the marketplaces your organization owns and the personal marketplaces of its members, sorted by `created_at` with the newest first. Two filters narrow the list: `owner_type`, which takes `organization` or `user`, and `source`. The `limit` parameter accepts values from 1 to 1,000. Calls need an Enterprise Admin API key with the `read:plugins` scope, and the Plugins API is offered only to Claude Enterprise organizations, excluding those with HIPAA readiness enabled.